One encrypt call and one decrypt call are what reveal a faulty key policy on Claude Platform on AWS. If you wrote the policy for an AWS KMS key incorrectly, expect the problem to show when those two calls run, for example as a KMS access error. They run as the check performed while the key is being attached to a workspace, the final step of setting up CMEK (customer-managed encryption keys).